**Opus 5 let me disable thinking at low effort. Same trick on Opus 5.5?**

*With Claude Opus 5 I paired `thinking: { type: "disabled" }` with `low` effort and it was accepted. I figure the newer models work likewise.*

They do not. Thinking is always on for Claude Opus 5.5, Claude Opus 5.6 and Claude Sonnet 5.6. The Claude API answers `thinking: { type: "disabled" }` with a 400 on these three models at every effort level, `low` included. A thinking budget is no workaround, since it also returns a 400.

What you can adjust is how deeply they think, through `output_config.effort`. Remove the `thinking` field, or send the equivalent `{ type: "adaptive" }`, and choose a level. In TypeScript:

```typescript
const response = await client.messages.create({
  model: "claude-opus-5-6",
  max_tokens: 16000,
  output_config: { effort: "low" },
  messages: [{ role: "user", content: "Name three prime numbers." }],
});
```